**One user, one unusually large request**

Most days, a hiking-guide publisher's agent edits a single trail description. Once a season, an editor needs all 300 descriptions cross-checked against new maps, and the developer is about to build a separate "bulk mode" session type.

No special session is needed in Claude Managed Agents (beta). If the agent has dynamic workflows enabled (`workflows` under the `multiagent_20261001` type), create its session as with any agent and describe the work in a `user.message`. That message can also ask for a workflow run, a background program that runs many agents and combines their results:

```text
Cross-check all 300 trail descriptions against the new maps. Use a workflow run for this.
```

The request adds to whatever the system prompt says about runs. The agent still determines whether and when to start one, and there is no additional API call. Amazon Bedrock doesn't offer the `multiagent_20261001` type.